**How do I work out where a meeting's notes are written? Some of my Claude Meetings records have a project ID and others don't, which is confusing my script.**

Use `claude_project_id`, a tagged ID such as "claude_proj_01HX...", which names the Claude project the meeting's notes are written to. In the Compliance API feed (GET `/v1/compliance/activities`) it is an optional field on `meeting_assistant_started`, `meeting_assistant_stopped` and `meeting_assistant_updated`. Its absence has a meaning. On a started record, it is missing when the start failed before the Claude Meetings assistant was tied to a project. On a stopped record, it is missing when the assistant had not yet been tied to one, and on an updated record when it was not tied to one. Have your script accept missing or null values.